Two tools with "earnings" in their names are available to Claude through one marketplace connector for creators, along with one named for balance and one named for submitting feedback:

```
vidiq_earnings_calculate
vidiq_video_earnings_estimate
vidiq_submit_feedback
vidiq_balance
```

That connector is vidIQ, whose Claude marketplace entry carries the tagline "Research and create for YouTube, Instagram & TikTok" and shows these four names in its list of tools.